`pdfimages`, a poppler-utils tool that extracts the images embedded in a PDF, is described as much faster than rendering pages in the performance tips of the pdf skill's REFERENCE.md (Anthropic's anthropics/skills repository). Alongside that comparison, the tips on image extraction advise matching resolution to the stage of work: low resolution for previews and high resolution for the final output. A typical call from the same reference follows.

```bash
pdfimages -all document.pdf images/img
```